**The `hillclimb` loop in four rules**

A `hillclimb` run, the Claude API skill's measured search for a better configuration, follows four rules:

1. Each round proposes exactly one change and runs the full task set.
2. The change stays only if the metric moved and the usage data shows the mechanism that was predicted for it.
3. Three consecutive rounds that bring nothing end the search.
4. The winning configuration is then confirmed on fresh runs.